Speakers at a developer conference upload draft slide decks so that Claude can suggest edits. Once the event ends, the drafts are clutter. The organizer's developer tracks a "remove after" date for each upload in a database column and clears old ones by hand.

File expiration in the Files API on the Claude API replaces that column. As of August 19, 2026, when the Files API left beta, a developer could set `expires_in_seconds` when uploading a file, and file objects reported `expires_at`. The developer works out how many seconds a draft should last, passes that number at upload, and reads `expires_at` to show speakers the date.

One condition applies: expiration came with the current response format, which is used for requests sent without the `files-api-2025-04-14` beta header. `/v1/files` requests that still sent the header kept working but returned the previous format.